# Questions and answers: practical details of contract redlining in Claude

*Redlining is the marking of proposed deletions and insertions in a contract. These answers cover doing it in a Claude chat.*

**My contract is stored in Google Drive. How does Claude get it?**
First enable the Google Drive integration. Then click the (+) button in the chat bar, browse through your Drive files, and select the contract that needs redlining.

**Is browsing Drive the only way?**
No. There are two alternatives. You can paste the Google Doc link directly into your prompt, or you can drag the file and drop it into the chat box area.

**I shared the contract, but Claude only summarized the changes it recommends. What do I say?**
State the format you want in explicit terms. Ask for "a redlined Word document with tracked changes and margin comments." That request directs Claude to put the edits into the document itself.

**Every vendor contract I review has to be checked for the same clause. Must I repeat that each time?**
Not if you work inside a Project, the Claude feature whose instructions are followed in each chat within that project. A rule such as "always flag unlimited liability clauses" can be written into the project instructions, and it then applies to each review you run there.

**Can a standing rule change the emphasis of a review as well as flag a clause?**
Yes. "Prioritize payment terms in your analysis" is an example of a project instruction that sets what Claude should weigh most heavily.